In May 2025, the founder of a news digest service was drafting a budget. He wanted to know which Claude models could look things up online for his app and what the lookups would cost.

Anthropic's May 7, 2025 launch of web search on the Anthropic API answered both questions. At launch, the tool was available for three models: Claude 3.7 Sonnet, the upgraded Claude 3.5 Sonnet, and Claude 3.5 Haiku. The price was $10 per 1,000 searches plus standard token costs.

His estimate therefore needed two lines, one for searches and one for tokens. At the launch rate, 5,000 searches came to $50, and the standard token costs of those requests were added on top. To start, he had to enable the web search tool in his API requests.